**When a device is cleared for the same-version swap**

Three findings let an administrator continue replacing the standard Claude Desktop on third-party (3P) package with the offline one: the device runs Windows build 22000 or later, all profiles were readable, and `Claude-3p` appears in neither `Claude_pzs8sxrjxfjjc\LocalCache\Local` nor `Claude_pzs8sxrjxfjjc\LocalCache\Roaming` for any user. Windows can delete `Claude_pzs8sxrjxfjjc` during the swap, and it might contain data from non-3P use of Claude Desktop, so its `LocalCache` folder goes into the backup. The 3P conversations and settings sit elsewhere, in `C:\Users\<user>\AppData\Local\Claude-3p`.